A developer building a customer-feedback analyzer on Claude Platform is writing internal architecture notes. Her draft says that, because the workspace uses the company's own key, every record always sits under that key. A teammate asks whether exceptions exist.

They do. With customer-managed encryption keys (CMEK), Anthropic may preserve specific records outside the customer's key, under Anthropic-managed encryption, in three narrow cases:

- Anthropic is required by law to retain the records.
- There is an exigent risk of serious harm.
- There are violations of Section D.4 of Anthropic's Commercial Terms of Service, or of equivalent terms in the customer's other applicable agreement with Anthropic.

Her notes should list all three cases and state that preservation covers specific records. She can add that each instance generates a Compliance API Activity Feed event with a reason code conveying its purpose.